A freelance developer has agreed to build a small service that reacts the moment something happens in a client's Zoom account. She has never kept a long-lived connection to Zoom open, and she wants one document that covers the whole job with working code to adapt.

Anthropic's knowledge-work-plugins GitHub repository has one. The Zoom plugin lives under `partner-built/zoom-plugin`, and its websockets skill includes a reference file, `skills/websockets/references/connection.md`, titled "WebSockets - Connection Management". It is a detailed guide to managing WebSocket connections to Zoom, and its examples are written in JavaScript. The guide walks through the connection lifecycle, authentication with a Server-to-Server OAuth token, token refresh, the connection URL, connection limits, keep-alive pings and reconnection with exponential backoff. The Zoom plugin itself is a Claude plugin for planning, building and debugging Zoom integrations.